Tomás, a platform engineer, cleaned up configuration on several servers over the weekend. On Monday an analyst reports that she can't pick up Friday's remote work in Claude Desktop: her SSH remote session now shows "This session needs your organization's launcher".

A launcher is what a host names to start Claude Code, and it can set up a sandbox around the session. The card means that a launcher started this session, or started the session that this one was made from. Continuing it depends on two conditions, and Tomás has to confirm both:

* The host still names the launcher.
* The setting `claudeCodeProcessWrapperEnabled` is on.

Claude Desktop shows this card only if a new session can use an AWS or Google sign-in on the host.